Harvey has a listing in the Claude marketplace, where it appears as an integration that users can add to Claude. The listing describes its role as bringing Harvey's legal intelligence into Claude, and it summarizes the uses in three parts: answering legal queries, searching vaults, and doing research. The connection is made through the Harvey MCP server, which exposes tools for this work.